**Q: I read that the Claude review channel Anthropic's marketers use was set up by a lawyer with no engineering background. Is that right, and how do people submit things?**

Yes. Molly Villagra, a product counsel on Anthropic's legal team who has no engineering background, set up the specific rules and instructions that Claude Tag follows in the dedicated Slack channel for marketing legal review. Claude Tag is Anthropic's way of bringing Claude into chat tools such as Slack. To request legal review, a marketer posts a link to the document in that channel, where Claude Tag examines every marketing asset first. Anthropic described this setup in its August 28, 2026 post "How Anthropic employees use Claude Tag."